`settings={"instructions": None}` clears a Slack channel's own instructions for Claude when it is passed to the Python SDK's channel update in the Claude Tag API (beta, Claude Enterprise organizations only).

```python
client = anthropic.Anthropic()

channel = client.beta.organization.claude_tag.slack_channels.update(
    "slch_011CZkZmRt4vNq8sHbYw2KdX",
    settings={"instructions": None},
)

print(channel.settings.instructions)
```

The channel in the response carries no instructions. From then on, only the instructions that the channel inherits apply there.